# From winning configuration to confirmed saving on the Claude API: a timeline

By this stage the set of surviving changes is usually short, because most cost levers do not fit a given workload and the cost profile taken at the start exists to find those that do. In the worked example of Anthropic's cookbook, tool search was ruled out by small schemas, context editing and compaction by short loops, and code execution by the lack of numeric work, while the closest contenders on cost each lost a correct answer.

**Before cutover.** Keep-or-revert has already been settled on eval evidence. Now shadow-run the winner, exercising it on live traffic alongside the current configuration. Plan for production spend to be roughly double during that period.

**Cutover day.** Switch over and leave the eval running. For an early look at tokens, a Console organization can pull hourly buckets from `usage_report/messages` for the hours before and the hours after. Dollar amounts for today are absent from every legacy report. They come from `/analytics/cost`, and only after its `data_refreshed_at` has advanced far enough to cover both sides of the comparison.

**After cutover.** Confirm the saving in the usage and cost reports. A sound comparison draws the before and after figures from the same API at the same bucket width, places both ends on bucket boundaries, and sets `ending_at` at or before a `data_refreshed_at` that has already been observed.

**When to skip the confirmation read.** The reports confirm a saving only for traffic that can be attributed to this workload. If its API key is shared with other traffic, attribution may not be possible, and the report totals should not be presented as proof.